**Q: An inspector rejected a lot. What does the Claude for Manufacturing plugin put in the nonconformance report, and what about parts that already shipped?**

The `ncr-writeup` skill writes the nonconformance report (NCR) against the specific requirement that was violated, cited to a document and a page. It reasons out how many parts are actually suspect, shows that reasoning, and places every one of them across all five locations. Locations nobody has checked yet are not allowed to read as clear. At the moment of writing it searches your prior NCRs to tell you whether this has happened before and whether the last fix held. If any of the parts are already at a customer, it drafts the notification against its contractual clock without being asked.